**Effort: the lever to pull when prompts fall short**

Effort is a setting with calibrated levels that steers adaptive thinking, the behavior by which Claude determines for each request whether to think and how much. Prompt wording can steer it as well, with an exception: on Claude Haiku 5.5, Claude Sonnet 5.5, and Claude Fable 5.2, a prompt does not reliably reduce thinking. For those three models, lower the effort level. Keep in mind that asking for less thinking can reduce quality on tasks that need the reasoning.